### Common causes of `Unable to connect to API` in Claude Code

`Unable to connect to API` errors in Claude Code indicate that the TCP connection to the API failed or never completed. Three causes are common: the machine has no internet access, a VPN blocks `api.anthropic.com`, or a corporate proxy is required but hasn't been configured. Check also that your firewall allows the hosts listed in Claude Code's network access requirements. Failures that occur only intermittently are retried automatically by Claude Code.